# How to run a first Claude Code session

Claude Code is Anthropic's agentic coding tool, meaning it carries out whole development tasks instead of suggesting fragments. Anthropic's article "What are the key benefits of transitioning to agentic coding for software development?" describes getting started as follows.

**1. Know where it runs.** A web-based chatbot analyzes the snippets you paste into a browser. Claude Code operates directly in your terminal or IDE (integrated development environment), with full access to read and modify your codebase. Anthropic calls it the most comprehensive solution for developers who are ready to adopt agentic coding.

**2. Install it.** According to the article, installation takes just minutes.

**3. Start a session.** Navigate to your project directory and run:

```
claude
```

**4. Let it study the project.** Claude Code analyzes the project structure, identifies the framework and language patterns in use, and prepares to work with your specific development environment.

**5. Give it something small.** Anthropic recommends smaller tasks first, to build confidence. Its three suggestions are adding error handling to an API endpoint, refactoring a complex component, and writing tests for uncovered code.

**6. Approve the edits.** The article says you maintain full control, because Claude Code asks for your approval before making any file changes.

**7. Widen the scope.** After seeing its capabilities firsthand, Anthropic expects you to move on to more complex operations, such as cross-cutting refactors and architectural improvements.